**Q: We fixed a bug in the desktop extension our organization uploaded to Claude. How do I ship the fix, and does it install silently for people?**

In **Organization settings > Connectors** (Team and Enterprise plans), open the three-dot menu on the extension's row and choose **Upload new version**. The file you pick must have a `manifest.json` with a higher `version` and the same `name` as the one already uploaded, so raise the version number and leave the name alone.

The update isn't silent. For members who installed the extension from the directory, Claude Desktop downloads the update and asks whether they want it when they next open the app.